# Questions from an owner trying the Claude Small Business plugin

The Small Business plugin adds skills, which are instructions for specific business tasks, to Claude on the web or in the desktop app. It requires a Pro, Max, Ultra, Team or Enterprise plan.

**Can I get something useful before connecting any tools?**
Yes. The `seo-ai-visibility` skill needs no connectors. It checks how easy your business is to find through search engines and AI assistants, then gives you the fixes. Shopify and Wix are optional for it.

**Is there help with grants and bids?**
The `grant-rfp-writer` skill finds grants and bids that your business qualifies for, tells you which ones are worth pursuing and drafts the application. Its default tools are Docusign, Google Calendar, Google Drive or Microsoft 365, and Trello.

**Does Claude then make the call on pricing or signing?**
No. Claude's job is to prepare the work and show you what it found. The calls that matter, including what to charge, what to sign and what to send your accountant, are made by you and your professionals. A recommendation from `grant-rfp-writer` that a bid is worth pursuing is something for you to weigh.

**Will my business data be used to train Claude?**
Anthropic doesn't train Claude on your business data. Anthropic's Trust Center holds the full policy.